**New to Claude Code here. When it runs a command I only see the command and a number of lines. How can I read what actually came back?**

Press `Ctrl+O`. Out of the box, the Claude Code transcript folds every tool call into a brief summary, for instance the command Claude ran plus a count of the lines it output. That is what you're seeing. The `Ctrl+O` shortcut changes the transcript to the expanded view, where the details are visible. It applies to the whole transcript rather than to one tool call. If you'd prefer full input and output inline as each call happens, there's a `verbose` setting for that, listed in `/config` as **Verbose output** and set to `false` by default.